**My CLI prints straight to the terminal and can't un-print. Will a mid-response model switch break it?**

*I assumed the second model starts its answer from scratch, which would leave me with duplicated output.*

A handover doesn't restart the answer. With server-side fallback, the Claude Platform beta (header `server-side-fallback-2026-07-01`) that retries a refused request on another model within one API call, the fallback model continues from the text that has already streamed. What you printed stays valid, so keep appending the new text after it and remove nothing.

The exception comes at the end of the stream. If the stop reason on the `message_delta` event is `refusal`, no model answered and the text should be discarded, so your CLI needs a way to handle that outcome.